Requests to Claude Managed Agents on Amazon Bedrock (beta) are signed with an IAM role's credentials. For the SDK client to do that signing, the environment must not hold a Bedrock bearer token, so remove `AWS_BEARER_TOKEN_BEDROCK`. The client also needs a region that offers Claude Managed Agents, and you supply it through `AWS_REGION`.